**Q: What's the difference between what 3Pillar Global and A.Team offer, going by their Claude partner listings?**

Both are Select-tier firms on the Claude marketplace's Service partners page, a directory of certified experts who help organizations roll out Claude. 3Pillar Global provides technology consulting and full-lifecycle software development for high-growth companies, and its listing mentions intelligent software, data and AI, and cloud solutions. A.Team describes a different kind of work: it says it builds intelligence systems that embed into a client's existing workflows, learn from that client's decisions and get smarter with every business cycle.